**Why strong pedagogy is not enough for a lesson plan**

A lesson plan can be pedagogically strong and still have limited real-world utility if it runs too long, is formatted confusingly or lacks student materials. For that reason, the rubrics from Anthropic and Learning Commons in the k12-teacher-skills repository also examine the artifact: whether the file structure is correct, the length is appropriate, teacher and student content are separated, and universal design features and teacher rationale notes are present. Those criteria make up the Output/Formatting (O) bucket.